A single sentence on what the period actually says about the business's growth engine is the first thing an owner reads under the heading "Growth pulse — <period>". After it come "The numbers", then "What's working", then "What isn't", then "Do these three things". If any data sources were unavailable during the run, an appendix lists them at the very end. That sequence is the structure prescribed by the output template of the growth-pulse skill in Anthropic's Small Business plugin.